Every failure gets the same treatment in a car dealership group's cleanup job: wait, then resend. The job calls the Compliance API's Delete project endpoint on Claude Enterprise projects in the new projects experience (`is_coordinated` is `true`), and some projects fail again each time.

The response shows which problem occurred:

| Response | What it points to |
| --- | --- |
| 403 | Organization settings refused the delete. |
| 409 | Sessions block the delete, and nothing was deleted. |
| Timeout, 429, or 5xx | A partial delete and retry situation. |

The third row is the retry case. A project with many sessions can take several calls, and sessions already deleted stay deleted. The job should not repeat a call whose response carries `x-should-retry: false`. Otherwise it repeats with backoff after a timeout or 5xx, and waits at least `retry-after` seconds after a 429, backing off if the 429 repeats.